`io.Copy(out, file.Body)` writes a downloaded code execution file to local disk in an Anthropic Go SDK program. It runs once per entry of `fileIDs`, a `[]string` filled with each `output.FileID` while reading Claude's response. In every pass, `file` comes from `client.Files.Download`, `out` comes from `os.Create(id)`, and both `file.Body` and `out` are closed afterwards.

```go
for _, id := range fileIDs {
    file, err := client.Files.Download(ctx, id, anthropic.FileDownloadParams{})
    if err != nil {
        log.Fatal(err)
    }
    out, err := os.Create(id)
    if err != nil {
        log.Fatal(err)
    }
    if _, err := io.Copy(out, file.Body); err != nil {
        log.Fatal(err)
    }
    file.Body.Close()
    if err := out.Close(); err != nil {
        log.Fatal(err)
    }
}
```